The same cleanup bug can be loud or quiet depending on which side of the summary the old messages land. Behind the summary, they may be accepted and simply delivered to Claude again; on a model with preserved thinking, thinking inside them and after them becomes invalid too. Ahead of the summary, the Claude API refuses the request with status 400. This applies to on-demand compaction, the beta under `compact-2026-09-04` in which a signed `compaction` block replaces the messages it summarizes, and the 400 error is named `compaction_block_misplaced`.